**Q: We upgraded the Anthropic Ruby SDK and suddenly there are extra spans in our traces that nobody on the team added. Where are they coming from, and can I switch them off?**

They come from the SDK. Version 1.79.0 of the Anthropic Ruby SDK (2026-10-14) added native OpenTelemetry tracing. If your app registers a global tracer provider, the SDK creates spans with it after the upgrade, and those spans are exported along with the rest of your traces. Requests also get trace context headers from the global propagator.

There are two ways to disable this. You can pass `open_telemetry: false` to the client, or you can set an environment variable:

```
ANTHROPIC_OPEN_TELEMETRY=false
```